Google Ads Optimizer by Automations.app shows "Verified" as its developer tier in the Claude marketplace. The marketplace explains the label this way: "Verified plugins come from developers whose identity Anthropic has verified." For this plugin, which audits Google Ads campaigns and validates conversion tracking, the developer named on the listing is Automations.app.